Visual QA in the `pptx` skill of Anthropic's anthropics/skills repository means converting slides to images and inspecting each one fresh, with a subagent suggested if one is available. The skill's reason is that after staring at generating code, one tends to see what one expects. Overflowing or cut-off text is checked first, being the most common defect and always visible to users. Where the previewer renders a font unreliably, Claude should trust the ~10% slack it left in the container, not the apparent fit.